**Q: I have the email agent open in two browser windows. When a listener changes some data, do I have to poll or refresh to see it in both?**

Under the UI State and Components Specification for the email-agent demo in anthropics/claude-agent-sdk-demos, you shouldn't have to do either. The design keeps UI state (the persistent data behind the interface) in a database that is accessed via HTTP endpoints. When that state changes, the update is broadcast over WebSocket to all connected clients. Components, the React views in the chat interface, re-render automatically when the state they depend on changes. HTTP is the way to reach the stored state, and WebSocket carries the live updates, so both of your windows receive the listener's change.